**Claude Code keeps telling me "Google Cloud authentication failed" with a 403. Did my login expire?**

Probably not. Claude Code prints a message starting with `Google Cloud authentication failed` when Google Cloud's Agent Platform answers with a 403, and Agent Platform reserves that status for authorization denials. Expired credentials come back as a 401 and produce a different message, `Google Cloud credentials expired or invalid`. With the 403, the usual explanation is one of two things: the identity you authenticate with lacks an IAM permission, or the model hasn't been enabled for your Google Cloud project. This wording appears from Claude Code v2.1.273 onward.